**Q: I spend a lot of my week building reports for leadership. Did reporting get faster for anyone at the International Rescue Committee once they had Claude?**

Anthropic's case study gives two individual examples from the International Rescue Committee (IRC) pilot of Claude Enterprise. One program user now prepares analysis and slides for senior management in under 30 minutes, work that previously took a full day. Separately, a senior program coordinator said that portfolio-level synthesis, which once required more than a month of manual Excel work, is now immediately available. Each result comes from one person in the pilot.